# Claude's Multilingual Support: Scope and Evidence

Multilingual support on Claude Platform is a stable capability rather than a beta. Claude reads input and writes output in most world languages that use standard Unicode characters. It does particularly well on zero-shot tasks across languages, meaning tasks that it is given without worked examples in the prompt.

Quality is not identical in every language. Widely spoken languages are where Claude is particularly strong, and languages with fewer digital resources still get meaningful capability.

Anthropic quantifies this variation with Global-MMLU, a benchmark that extends the MMLU (Massive Multitask Language Understanding) test set to 42 languages. The published numbers are zero-shot scores, and each one is expressed as a percentage of the same model's English score. English is therefore 100% for every model, and a figure of 99% means that the model reached 99% of what it scored in English.

The published table covers four models: Claude Fable 5.2, Claude Opus 5.6, Claude Sonnet 5.6 and Claude Haiku 5.5. Besides English, it reports 14 languages:

- Spanish, Portuguese (Brazil), Italian, French and German
- Indonesian, Chinese (Simplified), Korean and Japanese
- Arabic, Hindi and Bengali
- Swahili and Yoruba

These 14 languages are the ones reported, and they are not a limit on what Claude handles. Claude is capable in many languages outside the table. A developer whose users write in some other language should test Claude in that language on the application's own use cases.